`output_config={"effort": "medium"}`, paired with `thinking={"type": "adaptive"}`, controls thinking in a Python SDK request to Claude Sonnet 5.6. Together they stand in for the Claude Sonnet 4.6 argument `thinking={"type": "enabled", "budget_tokens": 10000}`, which Sonnet 5.6 rejects with a 400 error. Besides `"medium"`, the effort value can be `"max"`, `"xhigh"`, `"high"` or `"low"`. A complete Messages API call follows.

```python
client.messages.create(
    model="claude-sonnet-5-6",
    max_tokens=16000,
    thinking={"type": "adaptive"},
    output_config={"effort": "medium"},
    messages=[{"role": "user", "content": "..."}],
)
```